The Sendcloud plugin for Claude, which links a Sendcloud shipping account to Claude, has an `event-subscriptions` group of tools acting on two kinds of object: connections and subscriptions. For each kind there are tools to get one, list them, patch one and delete one. Three examples from the group:

```
event-subscriptions_scp_get_list_connections
event-subscriptions_scp_patch_subscription
event-subscriptions_scp_delete_connection
```